An engineer is adding Claude to a kiosk controller that makes plain HTTP calls with no SDK. He hands the streamed response body to a JSON parser as one document, and parsing fails.

Over raw HTTP, the Claude API returns a streamed response as Server-Sent Events (SSE), a sequence of small text records. Every event has an `event:` line giving its name and a `data:` line holding a JSON object, whose `type` field repeats that name:

```
event: content_block_stop
data: {"type":"content_block_stop","index":0}

event: message_stop
data: {"type":"message_stop"}
```

The kiosk's parser should read the body event by event and apply the JSON parser to the content of each `data:` line. Because the name appears in both places, the code can branch on either the `event:` line or the parsed `type` value.